**Building a workspace roster in Terraform: whom to list**

A roster for a Claude workspace might include three developers, an organization admin, and a billing member. Only the developers belong in the Terraform configuration. The admin and the billing member hold a role in all workspaces to begin with, so the API turns down both adding and removing them. People with an organization role such as developer or user are the intended subjects of the Anthropic Terraform provider's `anthropic_workspace_member` resource.